**How to record a video call with the Scriptivox plugin for Claude**

Scriptivox is a transcription plugin listed in the Claude marketplace. These steps cover capturing a call and reviewing it in the chat.

1. **Connect your account.** The plugin runs on your own Scriptivox account. At connection you pick either your Scriptivox plan, which carries the same minutes and limits as the Scriptivox website, or your API credits. You also decide how much Claude may do.

2. **Send a bot to the call.** Scriptivox can send a bot to record a Zoom, Google Meet, Teams or Webex call. If the recording already exists, ask Claude to transcribe its Google Drive or Dropbox link instead, or drop the file into the chat's upload box.

3. **Know the meeting tools.** The plugin's meeting tools include `open_meeting_bot`, `list_scheduled_meetings`, `cancel_scheduled_bot` and `get_meeting_participants`. Its automation tools include `create_automation`, `list_automations` and `get_automation_run`.

4. **Review the result in the chat.** Progress is shown while a file transcribes. The transcript appears together with its audio, and clicking any line starts playback from that point. Your library of past transcripts is also available there, along with a subtitle editor that downloads SRT or WebVTT files.

5. **Check the connection later.** Your Scriptivox Connected apps page lists every app connected to the account. On it you can see when an app was last used, switch AI access off, or disconnect the app.